**Q: My team keeps hearing about Claude Tag. What is it, and does each of us need to hook up our own accounts before we can use it in a channel?**

Claude Tag is Claude working inside your team's Slack channels, and individual channel members have nothing to set up. An organization Owner gives Claude Tag its own accounts to the tools the team uses, so it shows up in Slack already able to act. After that, anyone in a channel can tag it into a problem by writing `@Claude` along with what they need. A new teammate who joins `#launch-week` this morning, for instance, can ask Claude about launch prep right away without connecting anything first.